# A short glossary of Claude Managed Agents identifiers

Claude Managed Agents is a hosted agent: Anthropic runs the agent loop, and each run of an agent is called a session. The names below appear when an application is set up and when its code reads a session's event stream. They do not depend on the SDK language.

**`ant apply`.** The command that performs setup. Agents and environments (the sandbox configurations that sessions run in) are written as version-controlled definition files, and `ant apply` syncs them.

**`claude-lock.json`.** The file in which the IDs of those agents and environments land once `ant apply` has run.

**`evaluated_permission`.** A field on a tool-use event that shows whether the client has to confirm the call.

**`ask`.** The value of `evaluated_permission` that marks a paused call. The call stays on hold until the client sends `user.tool_confirmation`.

**`stop_reason`.** The value that accompanies a `session.status_idle` event. Client code reads it to decide whether to keep consuming the stream.

**`budget_reached`.** A `stop_reason` that makes the client break out of its event loop even though it is not terminal. The session can carry on later, and exactly one kind of action resumes it: changing the budget or removing it.

**`span.model_request_end`.** The event on which usage is reported. Code that tracks usage listens for this event.

**`agent.custom_tool_use`.** The event that signals a call to a custom tool. Runtime code has to handle every occurrence.